**Troubleshooting: a C# MCP server breaks when it runs over STDIO**

*Symptom.* A Model Context Protocol (MCP) server written in C# uses the STDIO transport, and its JSON-RPC messages are corrupted, so the server does not work.

*Cause.* Something is writing to standard output (stdout). On a STDIO-based server, text written to stdout corrupts the JSON-RPC messages and breaks the server. There are two places to look.

*Check 1: your own console calls.* Search the project for `Console.WriteLine()` and `Console.Write()`. Both methods print to stdout, so a STDIO-based server must never call them. Remove every occurrence.

*Check 2: the host builder.* The `ApplicationHostBuilder` should come from `CreateEmptyApplicationBuilder`, not from `CreateDefaultBuilder`. The empty builder ensures that the server writes no additional messages to the console. The line in `Program.cs` should read:

```csharp
var builder = Host.CreateEmptyApplicationBuilder(settings: null);
```

*Keeping your diagnostics.* Removing the console calls does not mean giving up logs. The recommended practice for a C# MCP server is a logging library whose output goes to stderr or to files, which leaves stdout untouched.

*When this entry does not apply.* The stdout ban belongs to STDIO-based servers. An HTTP-based C# MCP server can log to standard output, because that output doesn't interfere with HTTP responses. The choice of `CreateEmptyApplicationBuilder` is likewise necessary only for servers that use the STDIO transport.